**We have customer names in a spreadsheet and Claude API access. Is that enough to begin the end-customer ZDR eligibility check?**

Not quite. To check which end customers (your own customers) are eligible for zero data retention (ZDR), you need:

- **Accepted terms.** Anthropic's eligibility list is available only after your company accepts the Platform Zero Data Retention terms.
- **A customer list** with each company's legal name and primary domain, so informal names won't do.
- **A user profile** for each end customer you mark.
- **Credentials** with the developer role or higher.
- **Legacy ZDR**, but only if you separate traffic by workspace.

Accepting the terms too early can give ZDR to ineligible end customers, so review how to separate eligible traffic first.